With a short gap before lab meeting, a postdoc wants a quick check on whether his zebrafish proposal has boxed him in. Phase 1 of the Parameter Fixation Strategy, in the scientific-problem-selection skill of Anthropic's Bio-Research plugin, is a 10-minute Parameter Inventory that identifies what is already fixed in a project idea. He fills in a table with six rows: system, question, tool/method, application, timeline and resources. For each he writes his choice and marks it FIXED (must stay) or FLOATING (could change), abbreviated F and FL, with a column for why it is fixed. Then he counts the rows marked FIXED. If the count is more than two, the skill says he may have over-constrained the problem.